Carlos makes safety walkthrough videos for a warehouse crew, and many of his coworkers read Spanish more easily than English. He wants the words to appear on the picture itself.

The /subtitles command in the VideoDB plugin, found in the Claude marketplace, burns subtitles into a video, which means the text becomes part of the image:

```
/videodb:subtitles <YouTube link, URL or m- id> [style, e.g. "white on black box" or "translate to Spanish"]
```

He names the video by YouTube link, URL or m- id (an identifier beginning with m-), then adds a style. For his crew, "translate to Spanish" fits; "white on black box" is an example that sets the look.

If Carlos wanted the transcript as text rather than subtitles in the video, the command to use would be /videodb:transcript.